# Constructor options of the computer toolset (Anthropic Python SDK)

The computer toolset, `computer_toolset_20260801`, is a single `tools[]` entry that gives Claude desktop tools such as `screenshot`, `left_click` and `type`. In the Anthropic Python SDK it is used through `client.beta.messages`, and you supply the driver by subclassing `BetaAbstractComputerToolset20260801`. Three constructor options shape how the toolset behaves. In the example, `MyDesktop` is such a subclass and passes its options on to `super().__init__(**options)`; `backend` and `confirm` are your own objects.

```py
desktop = MyDesktop(
    backend,
    configs={"zoom": {"enabled": False}},
    tool_configs={"cache_control": {"type": "ephemeral"}},
    confirm=confirm,
)
```

**`configs`** addresses individual tools by name. The value above switches `zoom` off.

**`tool_configs`** has a similar name but a different target: the toolset's `tools[]` entry. Passing `{"cache_control": {"type": "ephemeral"}}` places `cache_control` on that entry.

**`confirm`** is a callback that is consulted before each call runs. Approval is strict: the call goes ahead only when the callback returns `True`. Any other answer, such as `None` or the string `"yes"`, is a refusal, and an exception inside the callback refuses the call as well. To choose the words of a refusal, raise `ToolError` (from `anthropic.tools`) with your own message.

Whether `confirm` is optional depends on which tools are enabled. As long as any of `type`, `key` or `hold_key` is on, the constructor requires the callback. A toolset built without one asks nothing at all, so every call runs unreviewed, clicks included.